Last year a middle school science teacher made three versions of one worksheet by hand. He fixed a question in one copy and forgot the other two, so the groups ended up answering different things. This year he wants versions that match and that he can still change and print.

The `k12-lesson-differentiation` skill, included with Claude for Teachers, produces four documents in a single output turn. One is a teacher-facing differentiation plan, written for the teacher himself. The other three are student-ready tier documents, one each for students below, at and above grade level. All four come as editable, printable documents.

The mismatch he ran into is addressed in how the skill builds them: content shared across the tiers is written once, so the tiers cannot drift apart.